A recipe assistant saves every chat turn to its database with an extra `id` field, and its developer had modeled the saved row as an interface built on the SDK's message type. Upgrading the Claude API TypeScript package `@anthropic-ai/sdk` to 1.0.0, the first release on API version `2026-10-21`, breaks that declaration.

`Anthropic.MessageParam`, the type of a message in a Messages API request, used to be a single interface. In v1 it is the union `UserMessageParam | AssistantMessageParam | SystemMessageParam`. An interface cannot extend a union, and a class cannot implement one. A type alias with an intersection keeps the stored shape working for every role:

```typescript
// Before
interface StoredMessage extends Anthropic.MessageParam {
  id: string;
}

// After
type StoredMessage = Anthropic.MessageParam & { id: string };
```

If a table holds turns from one role only, naming that role's type, such as `UserMessageParam`, is the other way out.